Sending a first message to `claude-haiku-5-5` through Claude Models on Google Cloud (Anthropic managed) takes three steps in TypeScript: build a client from a GCP project id and a workspace id, await a `messages.create` call, and read the `content` of the returned message. The class that does this is `AnthropicGoogleCloud`, imported from `@anthropic-ai/google-cloud-sdk`.

```ts
import { AnthropicGoogleCloud } from '@anthropic-ai/google-cloud-sdk';

const client = new AnthropicGoogleCloud({ project: 'my-gcp-project', workspaceId: 'wrkspc_...' });

const message = await client.messages.create({
  model: 'claude-haiku-5-5',
  max_tokens: 1024,
  messages: [{ role: 'user', content: 'Hello, Claude!' }],
});
console.log(message.content);
```